**Usage counters in a Get Messages Usage Report result**

Every item in a time bucket's `results` array from Get Messages Usage Report (`GET /v1/organizations/usage_report/messages`) reports tokens in four fields: `uncached_input_tokens`, `cache_read_input_tokens`, `cache_creation` and `output_tokens`. Server-side tool usage appears in `server_tool_use.web_search_requests`. An excerpt:

```json
"cache_read_input_tokens": 200,
"output_tokens": 500,
"server_tool_use": {
  "web_search_requests": 10
},
"uncached_input_tokens": 1500
```

The `cache_creation` field, omitted above, is an object covering input tokens for cache creation. This Claude API endpoint is legacy; new integrations should use `GET /v1/organizations/analytics/usage`.